**200 extra tokens, six times per case**

To cut costs in a Claude API agent, a developer drafts a new prompt rule of 200 input tokens. The agent sends six requests per eval case, so the rule adds 200 × 6 = 1,200 input tokens to each case. If the predicted saving is smaller than that added cost, the candidate can be dropped without spending a hill-climb round. This arithmetic is pricing the instruction, the first step for any prompt-text change when cost is the goal.